A data analyst named Hana prefers not to sign in to her tools through Google, but she still needs to reach her team's Claude Console account. She can use the email option on the Claude Console login page. Hana enters her email address in the field and clicks "Continue with email." The Console then sends her a message whose subject line reads "Secure link to log in to Claude Console," and that message contains a login link. Because her inbox is crowded, the exact subject line is useful: searching for "Secure link to log in to Claude Console" helps her find the message. She then uses the link in it to continue logging in.